The telecom and entertainment examples in Claude for commerce, an open-source blueprint for commerce agents on Claude, use fictional data. Telecom's storefront provides account context, a plan matrix, and server-authored fee disclosures, and its merchant portal provides plan mix, price moves that state the lines affected, and protected regulated fees. Entertainment's storefront has timed holds, waitlists, transfers, a venue map, and all-in fee disclosures. Its merchant portal has event pacing, hold releases that add real capacity, and fee-preserving price moves.